Dana runs a two-person bakery supply shop online. Her checkout screens look dated, she has a pitch to a regional grocery buyer coming up, and she needs a banner for a spring sale. These are three different kinds of visual work, and she would rather not hunt for three separate tools.

Superdesign, a plugin listed in the Claude marketplace, covers all three. Its listing says it designs or redesigns frontend UI (the screens a visitor sees and uses), presentations, and marketing graphics. Since redesign is included, her existing checkout falls within its scope along with the new deck and banner. The work takes place on the Superdesign infinite canvas. To get it, Dana opens the listing at claude.com/marketplace/plugins/superdesign and selects "Add to Claude", which opens in a new tab.